Oskar runs a two-person game studio and lets Claude work with few interruptions. During a cleanup, Claude hands part of the job to a helper, and a command the helper tries is blocked. Oskar wants the chance to rule on that command himself.

He is using auto mode, a Claude Code permission mode that can block commands, and the helper is a subagent. Claude Code 2.1.349 improved auto mode so that it also asks you about a command it blocked in a subagent. The question does not come at the moment of the block. It comes once the subagent has finished. The improvement carries one condition: Claude Code must be connected to Anthropic directly. Oskar's setup connects that way, so on 2.1.349 he waits for the subagent to end and then answers the question about the blocked command.